An audit of header-handling code before an OpenAI SDK client is pointed at the Claude API should flag four lookups that will come back without a value. Two concern rate-limit ceilings, and the Claude API publishes those under other names, `x-ratelimit-tokens` for tokens and `x-ratelimit-requests` for requests. The other two concern OpenAI's version and processing-time headers. In Anthropic's OpenAI SDK compatibility layer, the four headers that are not returned are `openai-processing-ms`, `openai-version`, `x-ratelimit-limit-tokens` and `x-ratelimit-limit-requests`.